Sounding like another model can earn a high score in a Claude eval when the expected outputs were generated by that model and the grader scores by match to the reference. Correctness is then not what gets rewarded. An auditor therefore asks where the expected answers came from and tags the reply: a person wrote them, a person verified them, or a model produced them, and which model it was. This tag records the origin of the ground truth.